**My manager asked me to "build the Inference hooks integration." What am I actually building? A client that polls Anthropic?**

The calls go the other way: you build a server, and Anthropic calls it. An Inference hooks integration is an AI security server, an HTTPS service that you run. For every governed request, Anthropic sends it a signed `POST` that carries the conversation transcript, and your server replies with a verdict of allow or deny. When file checks are on, the server also gets file frames, which are delivered and answered the same way.

Confirm your plan first, since Inference hooks are available only to Claude Enterprise organizations.